Only ten failures are kept, and they disappear an hour after the last of them, so the failure history on the Claude Enterprise Inference hooks settings page is short. Entries omit your endpoint URL and all request content. They give the time, the error type, and a category that separates Anthropic-internal failures (`relay_error`) from trouble with your AI security server's endpoint or the connection (`webhook_error`). A line such as `HTTP 413` · `1.3 MB`, the returned status and the size of the body Anthropic sent, can accompany a `DlpWebhookStatusError`. This list is **Recent errors**.